A concert-listing site pays a scraping vendor for every venue page retrieved. Its developer is comparing alternatives in a spreadsheet and has left a cell labeled "fee per page load" for Claude Platform.

That cell is zero. The web fetch tool, which lets Claude retrieve full content from specified webpages and PDFs, comes at no additional cost on the Claude API. What you pay is the standard token cost of the fetched content that becomes part of the conversation context.

The spreadsheet therefore needs a token column in place of a per-fetch column. An average 10 kB webpage uses about 2,500 tokens, while a large 100 kB documentation page uses about 25,000, so cost follows the amount of content. To turn the tool on, add it to `tools` in a Messages API request:

```json
{"type": "web_fetch_20250910", "name": "web_fetch"}
```